**Q: My form elicitations in MCP leave out `mode`. I assume I can skip it when sending the user to a link as well?**

No, URL mode has to declare itself. In MCP specification 2026-07-28, `mode` is optional only for form-mode `elicitation/create` requests. `ElicitRequestURLParams`, the parameters a server uses to get information from the user by way of a URL, has three fields and none is optional:

```ts
interface ElicitRequestURLParams {
  mode: "url";
  message: string;
  url: string;
}
```

Set `mode` to `"url"` explicitly. Write a `message` that explains to the user why the interaction is needed, and supply in `url` the address the user should navigate to.